**Consistent findings docs across a research team**

PMs can receive findings docs that look alike no matter which researcher conducted the study, provided everyone clusters by the same rules. In Claude Cowork, those rules, namely the taxonomy and the quote format, are stored in a skill of your own that was made from a finished synthesis task. The way to get the whole team working from them is to share that custom skill, for example `/interview-findings`, with your teammates.